After each online product launch, a marketing analyst copies audience numbers, questions and feedback out of Zoom by hand. He would like a script to fetch them and wonders whether webinars need a different permission from ordinary meetings.

Among Zoom's classic OAuth scopes, which are the named permissions an app requests, webinar reporting sits under `report:read:admin` ("View report data"), the same scope that covers meeting reports. The Zoom plugin for Claude, in anthropics/knowledge-work-plugins, lists five webinar report APIs for it in its classic scopes reference:

- Get webinar detail reports
- Get webinar participant reports
- Get webinar poll reports
- Get webinar Q&A report
- Get webinar survey report

His script can therefore request `report:read:admin` for the attendee data, the audience questions, the poll results and the survey responses.